A developer tuning a recipe-suggestion bot grades every test prompt on two things: whether the recipe avoids the listed pantry gaps, and how appealing it sounds. She writes her own adapter for Claude's hillclimb eval report, and needs the report to know what those two scores are.

In the hillclimb/v2 schema, an adapter reads a run directory and produces `state.json`, and a renderer turns that file into `report.html`. The required `metrics` array holds `Metric` objects, each describing one thing that every example is graded on. The shape is `{ id, label?, kind, scale?, better? }`. The `id` is required, and it is the key under which the value is stored in `scores{}`, so the two spellings have to match.

```json
"metrics": [
  { "id": "uses_pantry", "kind": "binary" },
  { "id": "appeal", "label": "Appeal", "kind": "float" }
]
```

Scores for these metrics are then keyed `uses_pantry` and `appeal`.